**Matching the agent's working surface to a tool name**

Where will the agent act? For an agent built on Claude Sonnet 5 that has to operate a user interface, the matching capability is computer use, reachable in two ways: the toolset `computer_toolset_20260801` or the tool version `computer_20251124`. If the job stays within webpages, the browser use tool is available as well, and Claude Sonnet 5 supports it under the identifier `browser_toolset_20260801`.